A pipeline lead works at a studio that has its own way of doing things in Unreal, built up over several projects. He likes the idea of Claude Code operating the editor, but he expects that general-purpose behavior won't match his team's process.

The Unreal Engine Skills plugin, which gives Claude Code control of Unreal Editor through the Model Context Protocol, allows for this. It supports project-specific Agent Skills that override its defaults, and the stated purpose is custom studio workflows. Out of the box, the plugin's SessionStart hook detects an Unreal project and injects context so that Claude defaults to Unreal Engine conventions like UObject patterns, Slate UI, and UHT reflection.

Where the studio's workflow differs from the plugin's defaults, the lead can supply Agent Skills for that project. Since the skills are project-specific, he can tailor them to the game his team is building.